`web_search_20250305` and `web_fetch_20250910` are tool versions that can be listed side by side in one Claude Messages API request, which combines searching and fetching. Each definition has its own `max_uses` limit, and the `citations` setting is placed on the fetch tool. This Python SDK example allows three searches and five fetches:

```python
client = anthropic.Anthropic()

response = client.messages.create(
    model="claude-opus-5-6",
    max_tokens=4096,
    messages=[
        {
            "role": "user",
            "content": "Find recent articles about quantum computing and analyze the most relevant one in detail",
        }
    ],
    tools=[
        {"type": "web_search_20250305", "name": "web_search", "max_uses": 3},
        {
            "type": "web_fetch_20250910",
            "name": "web_fetch",
            "max_uses": 5,
            "citations": {"enabled": True},
        },
    ],
)
print(response)
```